`tests/test_diagnose_device.py` is the test file that came with variant v1 of the support-desk "as-tool" example run in anthropics/single-agent-loop-kit. It covers `diagnose_device`, the router tool that calls the `diagnostics` subagent and returns a structured, checked result. The tests exercise the tool's two failure paths and its happy path, and they do so without calling a model.